Two pieces of information go with the join step when an iOS app enters a Zoom Video SDK session: a session name/topic and a display name. By that point the app has already fetched a token from its backend, initialized the SDK and attached its delegates. These join inputs are listed in the iOS Video SDK lifecycle guide of the Zoom plugin, which is partner-built and published in Anthropic's knowledge-work-plugins repository on GitHub.